**A week of delivery health: a worked timeline**

This hypothetical timeline follows one OpenTelemetry destination (an OTLP/HTTP endpoint that receives exported spans) as seen through the `anthropic_beta_telemetry_destination` data source in the Anthropic Terraform provider. It tracks the three fields of `delivery_health.traces`, which report the most recent span delivery results, alongside `updated_at`, the time of the last change to configuration or state.

**Monday, before any delivery.** `last_error` and `last_error_at` are null because nothing has failed. `last_success_at` is null because nothing has succeeded.

**Tuesday, first success.** `last_success_at` gains a value. `updated_at` stays where it was, since changes to `delivery_health` do not move it.

**Wednesday, a failure.** `last_error` now reads `HTTP error (status 503)`, and `last_error_at` is set with it; the two always change together. Other example messages are `temporary DNS failure`, `TLS failure`, `timeout`, `connection failure`, `redirect (status 301)` and `invalid address`. That last message covers both a hostname that doesn't exist and an address that isn't publicly routable.

**Thursday, another success.** Wednesday's error remains in place, because a later success does not clear it. `last_success_at` is now later than `last_error_at`, which shows that a delivery has gone through since the failure.

**Friday, edits.** An update sets a header to the value it already had, and `updated_at` changes, as it does for any update that sets a header value. Later, a single workspace is added to the destination's list, and `updated_at` does not change; removing a single workspace would leave it alone too. An update that changes the list would have moved it.